**`hooks/`, `skills/`, and `SKILL.md`: exact names required**

`hooks/`, `skills/`, and `SKILL.md` are examples of the component folder and file names that Claude Code expects in a plugin. Both the spelling and the capitalization must match exactly. The Claude plugin directory checks these names as part of confirming that Claude Code can load each hook, skill, command, and agent file, and a mismatch blocks the plugin rather than producing a warning or a reviewer hold.